**I'm new to administering Claude Code. What settings does someone get if they aren't in any of the groups we've ordered?**

When the organization's Claude Code managed settings are in `rbac_groups` mode, members who belong to no RBAC Group in `rbac_group_order` (the organization's RBAC Group order) receive the default Claude Code managed settings. The Claude beta API exposes those defaults at their own path:

```
GET  /v1/organizations/claude_code/managed_settings/rbac_group_default
POST /v1/organizations/claude_code/managed_settings/rbac_group_default
```

Use `GET` to retrieve the defaults. Use `POST` to set them for the first time or replace them, and to clear them, send `null` through that same `POST`.